Dana builds an MCP gateway at a logistics company, and her checks on tool calls live in hand-written middleware that no other team can reuse. She wants to know whether a standard for such checks exists yet. The effort to watch is the MCP Interceptors Working Group. Its charter, dated 2026-04-21, counts an accepted SEP (a specification proposal) as one mark of success. That SEP is to define the interceptor primitive with its two types, validators that return pass/fail decisions and mutators that transform context payloads, together with lifecycle event hooks and trust-boundary-aware chain execution. The charter listed SEP-1763: Interceptors with Draft status, so acceptance was still a goal at that date. Dana can read SEP-1763 for the motivation, but she should treat it as a draft and not as a finished specification.